Every service behind a water utility's outage-notice system is paid for on one Azure bill. A developer prototyped clearer customer notices with Claude, and her manager asked two things before approving it: could the usage appear with the rest of the Azure spending, and how would the service authenticate?

Claude in Microsoft Foundry answers both. It launched on November 18, 2025 and brought Claude models to Azure customers. Usage was charged through Azure billing, which settles the manager's first question, and access used OAuth authentication, which settles the second. The launch also gave access to the full Messages API, the interface for sending messages to Claude. For the utility, the route is to reach Claude through Microsoft Foundry, authenticate with OAuth, and let the cost of the notice generator land in the Azure billing it already uses.